After an overnight run, a site reliability engineer is asked what an automated agent did, and he would like the record to sit in Google Cloud's monitoring tooling where he can look it up. The webinar "Claude on Google Cloud: Monitoring and Securing Agents at Scale", from Anthropic and Google Cloud, covers this path. According to the webinar, Anthropic's Claude Agent SDK, the kit used to build Claude agents, emits OpenTelemetry traces and audit events into Google Cloud Observability. Those traces and events address one of the two questions the webinar poses to security and IT teams: how to trace and audit what an agent actually did, given that agents can now act across systems and make decisions without manual human review. The on-demand session shows how this emission works for agents in production.